**Q: Picture a grid of new-generation Claude model tiers by effort level. Which square gets the first eval run if the goal is lower cost, and where do the frontier model and my old model fit?**

Run the highest cost-plausible new-generation tier at low effort first. "Cost-plausible" means the tier survived a screen of projected costs, and tiers in doubt stay in. From that corner a pass sends you down a tier and a fail sends you to higher effort, so the next move is never ambiguous.

Two squares lie outside the grid. Above it is the frontier tier at low effort, an extension probed only after a fail. Below it is your old model at low effort, which serves as the round-0 diagnostic, run before the grid spends anything.